One report showing output against target, equipment downtime, and the cost of that downtime and missed output is something a plant manager can ask Claude to compile from production data. On the purchasing side, Claude can prepare a request for quotes for a buyer turning to another supplier, and it can compare the returned bids afterward. Production reporting and supplier sourcing are both among the processes run by skills in Anthropic's Claude for Manufacturing plugin.